Before adopting automatic removal of old tool output, Arjun's manager asks how much it saves and whether a 30,000-token threshold caps the context at 30,000 tokens.

A Claude Cookbook example on context engineering, published March 20, 2026, measured this for tool-result clearing in the Claude API (beta `context-management-2025-06-27`). A research agent read eight files. Without clearing, its context peaked at 335,279 tokens. With the `clear_tool_uses_20250919` edit set to a `trigger` of 30,000 input tokens and a `keep` of 4 tool uses, it peaked at 173,137 tokens. Both runs completed, the baseline in 5 turns and the clearing run in 7.

The trigger was therefore not a ceiling. It marks the point past which clearing can fire, and the context stayed well above 30,000 tokens because the most recent large tool results were kept.